A Java developer building a museum audio-guide backend wants to know whether the `Exhibit` class describes a shape Claude can return. The current habit is to fire a throwaway request after each edit and see what comes back.

The Claude Java SDK checks this on the developer's side. Structured outputs, which make Claude's response follow a JSON schema, support only a subset of the JSON Schema language. The SDK generates schemas automatically from your classes to align with that subset, and `outputConfig(Class<T>)` validates the derived schema locally, without sending a request.

```java
MessageCreateParams.builder()
    .model(Model.CLAUDE_OPUS_5_6)
    .maxTokens(2048)
    .outputConfig(Exhibit.class)
```

A second check follows remotely: the API validates the JSON schema when it receives the request. If the SDK version is outdated, local validation might reject a schema that remote validation accepts.